**Recipe: a preview script and a batch job on the same helper**

A small team asks Claude weather and arithmetic questions through the tool runner, a beta feature of Anthropic's Python and PHP SDKs among others. The runner is an iterable of Claude's messages. At each step it checks whether Claude requested a tool use, executes the tool if so, delivers the result to Claude, and yields the message that follows.

**Preview in PHP.** A developer wants to see the first tool that is requested and then stop. An ordinary `break` leaves the runner at any iteration, and there is no need to wait for Claude to finish calling tools. The variable `$runner` comes from `$client->beta->messages->toolRunner(...)`:

```php
foreach ($runner as $message) {
    $sawToolCall = false;
    foreach ($message->content as $block) {
        if ($block instanceof BetaToolUseBlock) {
            echo "[Tool call: {$block->name}]\n";
            $sawToolCall = true;
        }
    }
    if ($sawToolCall) {
        break;
    }
}
```

**Full answer in PHP.** With a newly created runner, `$finalMessage = $runner->runUntilDone();` returns the last message. Loop over `$finalMessage->content` and echo `$block->text` wherever `$block->type === 'text'`.

**Batch job in Python.** The nightly job logs the answer alone, so it calls `until_done()`. The tools `get_weather` and `calculate_sum` are defined with `@beta_tool`.

```python
client = anthropic.Anthropic()
runner = client.beta.messages.tool_runner(
    model="claude-opus-5-6",
    max_tokens=1024,
    tools=[get_weather, calculate_sum],
    messages=[{"role": "user", "content": "What's 120 + 75?"}],
)
final_message = runner.until_done()
for block in final_message.content:
    if block.type == "text":
        print(block.text)
```

Both languages filter on the block type before they read the text.